Testing Zoom Team Chat or Chatbot webhooks against code on a developer's own machine calls for exposing that local development host over HTTPS. The method given for this is a tunneling tool. The advice appears under "Local Testing" in the "Deployment Guide (Team Chat / Chatbot)", which ships with the team-chat skill of the partner-built Zoom plugin for Claude in Anthropic's knowledge-work-plugins GitHub repository.